**Cache keys and isolation in Claude prompt caching**

A cache key in Claude API prompt caching is generated from a cryptographic hash of the prompt up to the cache control point, the position marked by `cache_control`. As a result, only requests with identical prompts can access a specific cache. Organizations never share caches, even when their prompts match exactly. On some platforms the separation goes further, and caches are also isolated between workspaces within one organization.